Two teams at a logistics company want the same trace data about their Claude API usage: operations wants it in a monitoring tool, and the analysts want it in their own collector. Tomás, the administrator, had planned to build a relay that copies everything from one to the other.

Telemetry destinations in the Claude API make the relay unnecessary. A destination is an OpenTelemetry target owned by the organization. It bundles four things: an OTLP/HTTP endpoint, the request headers sent with each delivery, what the exported spans (trace records) contain, and the workspaces it covers. Spans from a workspace are sent to every enabled destination covering that workspace.

So Tomás calls `POST /v1/organizations/telemetry_destinations` twice, once per collector, and makes both destinations cover the workspace in question. An organization can hold at most 10 destinations, counting disabled ones.